**`name`, `source` and `description` in a Claude Code plugin entry**

`name`, `source` and `description` cover most plugin entries in a Claude Code `marketplace.json`, the file that lists a marketplace's plugins. `name` is the identifier that users type before `@` when they install. `source` tells Claude Code where to fetch the plugin: a relative path string works for a plugin inside the marketplace directory, and a source object works for one outside it. `description` is the line shown next to the plugin when users browse the marketplace in `/plugin`.

```json
{
  "name": "my-first-plugin",
  "source": "./plugins/my-first-plugin",
  "description": "A greeting plugin to learn the basics"
}
```